**Limits of sec-default's plain-prompt hold**

The sec-default mod for Claude Code holds the plain prompt (an ask naming nothing, answered by no host) when managed settings set permission policy, and that hold has stated limits. A managed source that was denied, has not arrived yet, or is replaced by an administrator's higher one reads as setting nothing, apart from what the engine takes from every source. The `--restricted` flag is not seen. Where nothing is set, a person's plugin may settle every ask that names nothing, the engine's safety prompts included.